**What can I actually control to get more prompt cache hits out of a Claude Message Batch?**

Three things are in your hands when you use prompt caching with the Message Batches API.

First, include identical `cache_control` blocks, the markers that flag content for caching, in every Message request in the batch. Second, keep a steady stream of requests going, so that cache entries don't expire after their 5-minute lifetime. Third, structure the requests so that they share as much cached content as possible, for example the same instructions and the same reference document, with only the user's question changing.

These steps raise the likelihood of hits without guaranteeing them. Batch requests run asynchronously and concurrently, so cache hits remain best-effort.